# The path of a vendor key through the road trip planner

In the road trip planner quickstart (anthropics/claude-quickstarts), a Claude Managed Agent calls the National Park Service and Windy APIs with keys it never holds. This sequence follows a key from setup to use.

**Stage 1: resources are created.** `./agents/setup.sh`, which requires `jq` and ant 2.0 or later, runs `ant apply --yes agents environments vaults`. The command creates the environment, vault, reviewer and planner. Their IDs go into `claude-lock.json` for `src/lib/resources.ts` to read. Because `ant apply` sends YAML and agent files whole, no vendor key may be written in them.

**Stage 2: keys enter the vault.** The script adds the two vendor keys as vault credentials and skips any the vault already has. They travel through heredocs in `agents/setup.sh`, the only permitted route. A CLI flag is not an acceptable alternative. The same script sets each credential's `injection_location`: the National Park Service wants its key in a request header, and Windy wants it inside the JSON body.

**Stage 3: the planner calls a vendor.** The vendor host has to be listed twice, in the environment's `allowed_hosts` and in the credential's `allowed_hosts`, as an exact host with no wildcards. Removing either entry makes the calls fail, each in its own way. The agent's `web_search` and `web_fetch` tools remain disabled, since the project's CLAUDE.md says that answers drawn from the open web would leave the vault demo proving nothing.

**Stage 4: the draft moves on.** The planner passes its draft to a second agent, an Opus reviewer that runs as a session thread, for a quick critique.